**Routing Claude calls through an in-house HTTP function**

A logistics company keeps its own implementation of the standard web request function, and all of its shipment-tracking code uses it. A developer adding Claude to draft delay notices wants the Anthropic TypeScript SDK to use that function too, and wonders whether this means forking the package.

It does not. Out of the box the SDK expects a global `fetch` function to exist, and there are two supported ways to substitute another. One is a polyfill, meaning an assignment to the global:

```typescript
import fetch from "my-fetch";

globalThis.fetch = fetch;
```

The other hands the function to the client constructor and leaves the global as it is:

```typescript
import fetch from "my-fetch";

const client = new Anthropic({ fetch });
```

`my-fetch` represents the company's module. If only the settings passed to `fetch` need changing, the `fetchOptions` object does that without replacing the function.